Autocomplete keeps coming up empty for a C# developer at an elevator-maintenance firm. He wants a typed object to fill in when defining a fault-triage agent on AWS, and he can't find its namespace. His Go and Java colleagues will need the same thing next sprint.

With Claude Managed Agents on Amazon Bedrock, a beta, each resource has parameter types that show the fields of a request. The type for creating an agent is named as follows:

- C#: `Anthropic.Models.Beta.Bedrock.Agents.BedrockAgentCreateParams`
- Go: `anthropic.BetaBedrockAgentNewParams`
- Java: `com.anthropic.models.beta.bedrock.agents.BedrockAgentCreateParams`

C# and Java share the class name `BedrockAgentCreateParams` and differ in namespace or package. Go breaks the pattern, so searching the Go SDK for "CreateParams" points the wrong way: its name starts with `BetaBedrock` and ends in `NewParams`. The C# developer passes his request through `client.Beta.Agents`.